# A conversation about staging and production webhooks in Claude Managed Agents

*Two engineers are wiring up notifications for Claude Managed Agents, which is in beta on the Claude API and Claude Platform on AWS. Their staging and production agents live in separate workspaces.*

**Priya:** Can one webhook endpoint registration cover both workspaces?

**Tom:** No. An endpoint belongs to exactly one workspace. On the Webhooks page of the Claude Console, `platform.claude.com/settings/webhooks?workspace=default`, we choose the workspace in the picker and register there. We'll do it once for staging and once for production.

**Priya:** What goes into a registration?

**Tom:** Three things make up an endpoint: the URL, the list of `data.type` values it subscribes to, and a signing secret. It gets only the event types on that list.

**Priya:** Staging sits on our internal network. Is that a problem?

**Tom:** It is. The URL has to be HTTPS, on port 443, with a hostname that resolves publicly. If Anthropic connects and the name resolves to a non-public IP address, the endpoint is disabled on the spot, and its `disabled_reason` reads `auto-disabled: endpoint URL resolved to an invalid address`.

**Priya:** And the secret? Can both services share it?

**Tom:** Every endpoint has its own. It's 32 bytes, prefixed `whsec_`, generated at creation and displayed only that one time. We store it securely and set it as `ANTHROPIC_WEBHOOK_SIGNING_KEY` in the matching service.

**Priya:** Let's subscribe to two event types now and add others when we miss them.

**Tom:** Then we lose history. An event emitted while nothing subscribes to its type is never delivered, and subscribing afterwards doesn't backfill it. Events also vanish when the final delivery attempt fails, with no signal, or while an endpoint is disabled. To see every transition, we reconcile by listing or fetching resources through the API.